`vertex` and `google_cloud` are the two Google Cloud extras (optional add-ons named in brackets) of the Anthropic Python SDK. The `vertex` extra supports Claude Models on Google Cloud (Google managed). The `google_cloud` extra supports Claude Models on Google Cloud (Anthropic managed).

```bash
# Claude Models on Google Cloud (Google managed)
pip install "anthropic[vertex]"

# Claude Models on Google Cloud (Anthropic managed)
pip install "anthropic[google_cloud]"
```